An `sk-ant-oat01-...` token is the short-lived Anthropic access token that an Azure workload uses to call the Claude API under Workload Identity Federation (WIF). The workload does not get it from Azure. It first obtains a JSON Web Token (JWT) issued by Microsoft Entra ID, then presents that JWT at `POST /v1/oauth/token`. The exchange returns the `sk-ant-oat01-...` token, and that credential is the one that goes with requests to Claude.